**Decision guide: does it count as evidence in a breakdown diagnosis?**

The breakdown-diagnosis skill in Anthropic's Claude for Manufacturing plugin ranks likely causes of a machine failure, called candidates, and gives Claude rules for what may support them. The questions below follow those rules. Those about close-out notes, the free text technicians write on work orders, apply after every note has been grouped by its exact text.

*Does the sensor window include the failure event?* Claude verifies this. If the window misses the event, Claude says so, and neighbouring data is not treated as though it showed the failure.

*Does the same close-out text appear on assets of different makes?* Then it is a template, a default the technician clicked and not an observation about this machine. It is still shown, carrying the label "same text on N assets — not specific to this machine", and it may be mentioned as a fleet-wide pattern. It is never cited as this machine's evidence for any candidate.

*Does the same failure recur on sibling assets of the same model?* That result is what the sibling search exists to find. Claude cites it as a fleet pattern for that model and names the work orders.

*Does the note appear only once?* It is that asset's evidence, and it is cited.

*Does a candidate have prior work orders behind it?* If so, the actual work order numbers and close-out notes accompany it, which lets the technician read what was done last time instead of accepting the ranking on trust. If not, the candidate stays in the list, because the skill considers an experienced hunch worth stating. It is labelled as a guess and marked as reasoning rather than evidence.